Sending emails, posting to social media, submitting forms, and messaging others on your behalf are actions that Claude in Chrome does not always pause on. Two things decide whether it seeks approval before pressing a button like "send" or "submit": what you asked for and which permission mode is active. If you want a look beforehand, state that in the prompt, and think about changing the mode to Manually approve, labeled Ask before acting in the classic side panel.